The `anthropic_service_account` data source in the Anthropic Terraform provider has exactly one required argument, `service_account_id`. It is a String holding the ID of the service account, a named non-human identity within the caller's organization. The schema lists it this way:

```
### Required

- `service_account_id` (String) ID of the service account.
```

Every other attribute in the schema, including `name`, `organization_role` and `created_at`, is read-only and also has the String type.